A graduate student in ecology opens the list of skills in her terminal session and finds entries she never installed on that machine. She wants to know where they came from.

The label beside each entry answers her. In Claude Code's Skills list, a skill synced from a claude.ai account appears with the label "claude.ai sync". The screenshot in Anthropic's changelog entry "Your claude.ai skills and plugins come with you to Claude Code" shows a Skills list of five skills, each labeled that way.

Those entries are present because skills and plugins enabled on a claude.ai account now sync to Claude Code terminal sessions signed in with the same account. The student's "claude.ai sync" skills are the ones she enabled on claude.ai. If she prefers not to sync them, she can set `syncClaudeAiSkills` to `false`.